**`secret` has two jobs**

`secret` (C# and Go: `Secret`) is a field that a claimed work item can carry in self-hosted Claude Managed Agents (beta). Anthropic issues the value for one particular session. Its first job is authentication: when the field is present, the worker running the session uses it to authenticate. Its second job concerns memory stores, which the worker needs the secret to mount. Treat it as a credential. It goes into the sandbox serving that session and nowhere else, and it must never be logged.